A blurry photo is one thing that can stop Anthropic's check of who a Claude user is from succeeding. An ID that has expired or cannot be read has the same effect, as does a technical issue. For someone verifying for an organization, a wrong business registration number is a further cause. Any of these can lead to a failed identity or business verification on Claude.